A user who starts an infringement triage without having set up a practice profile gets two ways forward. Saying "provisional" runs the triage on generic defaults, while running `/ip-legal:cold-start-interview`, which the prompt puts at 2 minutes, fills in the profile so the run is tailored to the practice. Claude detects the unconfigured state by finding `[PLACEHOLDER]` in the profile. This behavior is specified by `infringement-triage`, a skill in the ip-legal plugin of Anthropic's claude-for-legal repository.